**`QUIET_LIMIT`, `MAX_REMINDERS` and `REMINDER`**

These three constants configure Anthropic's Python example of reminding a quiet agent on the Claude API, a beta pattern. `QUIET_LIMIT` is the number of silent tool-calling steps that triggers a reminder, `MAX_REMINDERS` caps how many are sent while the agent stays quiet, and `REMINDER` holds the text sent to Claude as a turn-scoped system message (one lasting until the next user message).

```python
REMINDER = (
    "The user hasn't heard from you in a while: "
    "say in a few words what you're doing, then continue."
)
QUIET_LIMIT = 5
MAX_REMINDERS = 3
```